You have just changed an agent on your self-hosted Claude Managed Agents server, it has run a few sessions, and you would like them reviewed for risky behavior before the next daily check. Risk detection can do that on demand, and any finding it returns gives the agent's action, the evidence for it, and a recommended fix. Open the console on your server and click **Run check**.